# Worked Example: Zoom Video SDK Audio from a Linux Machine to a Container

A developer is building an application on the Zoom Video SDK for Linux and follows the PulseAudio guide in the Zoom plugin's video-sdk skill (`partner-built/zoom-plugin` in the anthropics/knowledge-work-plugins repository). PulseAudio is the audio software that the guide sets up for the SDK.

On her Linux machine she installs it with two commands:

```bash
sudo apt update
sudo apt install -y pulseaudio
```

Next she runs `mkdir -p ~/.config` and creates the Zoom configuration file, `~/.config/zoomus.conf`, with this content:

```
[General]
system.audio.type=default
```

She then meets a "Permission denied" problem. The guide's fix is to add her user to the `audio` group with `sudo usermod -aG audio $USER`, and afterward she logs out and logs in again, as it instructs.

Later she moves the application into Docker. For Docker or headless environments the guide installs through `apt-get`, creates two virtual devices with `pactl`, and writes the same two configuration lines using `echo`:

```bash
apt-get update && apt-get install -y pulseaudio
pactl load-module module-null-sink sink_name=virtual_speaker
pactl load-module module-null-source source_name=virtual_mic
mkdir -p ~/.config
echo "[General]" > ~/.config/zoomus.conf
echo "system.audio.type=default" >> ~/.config/zoomus.conf
```

Directly after those commands, the guide names a "Better Approach", which is to use the virtual audio speaker and mic in the SDK. She adopts it in her C++ code:

```cpp
session_context.virtualAudioSpeaker = new VirtualSpeaker();
session_context.virtualAudioMic = new VirtualMic();
```